Older clients may still send session headers, try to resume streams, or use HTTP methods other than POST. A Model Context Protocol (MCP) server that implements Streamable HTTP revision 2026-07-28 and nothing earlier SHOULD handle that traffic in set ways. An incoming `Last-Event-ID` header is disregarded because stream resumption does not exist. An `Mcp-Session-Id` header is disregarded too, and no session ID is created or sent back. A GET or DELETE aimed at the MCP endpoint is answered with `405 Method Not Allowed`.